**Q: If I hook up our project tracker, I shouldn't have to paste in finished tasks and milestones for the Operations plugin's `/status-report`. Have I got that right?**

You have. When a project tracker connector is connected, the status-report skill in Anthropic's Operations plugin tells Claude to pull project status, completed items and upcoming milestones automatically. It also instructs Claude to identify at-risk items and overdue tasks. A connector here is an MCP link between the plugin and one of your tools, and the skill refers to this one with the placeholder `~~project tracker`. These steps depend on that connection being in place. Without it, the command still works standalone, using the context and details you provide.